A weather-reporting service for sailing clubs generates a forecast PDF in memory. Before sending it to Claude, the Java code writes the bytes to a scratch folder, uploads from that path and then removes the scratch copy. The developer suspects the detour through disk is unnecessary.

He is right. Uploads to the Claude Files API are described by `FileUploadParams`, and the `.file(...)` method of its builder accepts three kinds of input: a `java.nio.file.Path` such as the result of `Paths.get(...)`, an `InputStream`, or a `byte[]`. Since the forecast already exists as a byte array, it can go straight in.

```java
// forecastPdf is a byte[] held in memory
FileMetadata meta = client.files().upload(
    FileUploadParams.builder()
        .file(forecastPdf)
        .build());
```

The scratch folder and its cleanup step can be dropped. This `client.files()` call is out of beta and needs no beta header, with Java SDK 2.56.0 or later.